**Q: I'm new to Claude Managed Agents on Amazon Bedrock. I pointed my session at a folder that's already in the sandbox, but how would the model know what's in there or what to do with it?**

Tell it through two optional fields on the `sandbox_path` resource, the entry type for a folder or file that the sandbox already holds. `description` says what the path holds and takes up to 1024 characters. `instructions` says how the agent should use the path and takes up to 4096 characters. Both are given to the model as context. Send them in the beta `POST /anthropic/v1/sessions` request:

```json
{
  "type": "sandbox_path",
  "path": "/opt/style-guides",
  "description": "House style guides in Markdown",
  "instructions": "Check these guides before drafting any report."
}
```

The session's agent also needs the `read` tool enabled.